The agent behind a museum's audio guide app is supposed to tidy the code that orders tour stops, but it has no copy of that code. For now the developer pastes snippets into each request by hand, although the whole project is on GitHub.

Claude Managed Agents can mount the repository into the session. A mounted repository is a session resource, an item listed in the `resources:` array when the session is created, and its `type` is `"github_repository"`. In the Ruby SDK the array goes to `client.beta.sessions.create`:

```ruby
session = client.beta.sessions.create(
  agent: agent.id,
  environment_id: environment.id,
  async_tools: {type: "enabled"},
  vault_ids: [vault.id],
  resources: [
    {
      type: "github_repository",
      url: "https://github.com/org/repo",
      mount_path: "/workspace/repo",
      authorization_token: "ghp_your_github_token"
    }
  ]
)
```

The agent must exist before this call, so `agent.id` is an ID stored from an earlier `client.beta.agents.create`. The vault in `vault_ids:` holds the GitHub MCP credential.